# Decision guide: configuring the MCP Inspector secret store

The secret store is where the MCP Inspector keeps credentials such as OAuth tokens and client secrets. The variables below are read by all of its clients: web, CLI, TUI and the experimental `mcpdo`.

**Do you want to name the store yourself?** Set `MCP_INSPECTOR_SECRET_STORE` to `keyring`, `file` or `memory`, in any letter case. The Inspector then uses that store without probing for an OS keychain. Leaving the variable empty is the same as not setting it, and an unrecognized value is ignored with a warning.

**Where should a file store live?** `MCP_INSPECTOR_SECRET_FILE` gives the exact path. Without it, the file is `secrets.json` inside `MCP_STORAGE_DIR` if that variable is set, and `~/.mcp-inspector/secrets.json` if it is not.

**How will the encryption passphrase arrive?** Prefer `MCP_INSPECTOR_SECRET_KEY_FILE`, the path of a file that contains the passphrase. Docker and Compose secrets fit this variable. Trailing line breaks are removed. A key file that is missing, unreadable or empty makes the store refuse both reads and writes.

**Which acquired OAuth tokens should be kept?** `MCP_INSPECTOR_PERSIST_TOKENS` offers three choices:

- `all`, the default, persists every acquired token.
- `access` leaves out refresh tokens.
- `none` means authorizing again on each run.

No value stops client secrets from being persisted.

```bash
export MCP_INSPECTOR_SECRET_STORE=file
export MCP_STORAGE_DIR=/data/inspector
export MCP_INSPECTOR_SECRET_KEY_FILE=/run/secrets/inspector_key
export MCP_INSPECTOR_PERSIST_TOKENS=access
```

These settings produce an encrypted `/data/inspector/secrets.json` that receives no refresh tokens.